**Protecting reasoning quality while cutting Claude API spend**

Switching to a cheaper model is the easiest way to cut an agent's cost, but it directly limits how intelligent the product can be. To avoid that trade early on, a builder keeps the agent's reasoning capability intact and looks for savings elsewhere first: caching, input and output token management, agent-loop efficiency and batching. For this reason the August 9, 2026 Claude Cookbook cost optimization guide says to begin by running the agent on Opus or Fable.